**Briefing for Estimators: Reading the Bid/No-Bid Recommendation**

The `customer-inquiry-intake` skill in Anthropic's Claude for Manufacturing plugin ends its first pass over a request for quotation (RFQ) with a recommendation on whether to bid. Four points explain how to weigh it.

**What it is scored against.** Claude scores against plant capability, the earlier check of plant constraints, and actual cost on comparable closed work orders. Standard cost is not the basis, because actual cost is the number that shows whether the last job of this kind made money. Each comparable is cited as of the date its work order closed, along with its age. A job from two years ago was priced in a different material market, and you should see that without looking it up.

**Which concerns feed the score.** Only violations that can be determined from stated facts halt the intake as hard disqualifiers. A concern that depends on a missing field reaches the score as an input instead, because disqualifying a job from a blank would be guessing. Tight but achievable tolerances, awkward materials and difficult-looking dates arrive the same way.

**When it arrives.** It comes immediately, on whatever is known. Most RFQs have at least one gap, so the skill never holds the score for the customer's answers. As long as questions are open, the recommendation is marked provisional and names the ones that would move it, for example: "if the material is 4140 rather than 4130 this becomes a no-bid." That tells you which answer to pursue rather than chasing them all equally.

**Who decides.** You do. The skill instructs Claude to recommend with reasoning and never to decide, since it knows nothing about the customer relationship or a strategic reason to take a marginal job.